**In my MCP Python SDK server I call `mcp.run()` with no arguments. I assumed that starts a web server. Which URL is it on?**

There is no URL, because that call doesn't start an HTTP server. If you name no transport (the way an app and an MCP server exchange messages), `mcp.run()` in the MCP Python SDK uses stdio, which is short for standard input and output. Under stdio, Claude Code itself starts your MCP server on your computer, once for each session, and you are the only person who can use it. A URL comes with the other main transport, Streamable HTTP, which you request by name: `mcp.run(transport="streamable-http")`.